A finance student has nine loose reasons for liking a stock and cannot see how to turn them into an argument for her class pitch. She looks at how Anthropic's initiating-coverage skill, in the equity-research plugin of the anthropics/financial-services repository, structures the same job. Task 5 of the skill gives the Investment Thesis section 800-1,200 words and builds it on 3-5 key thesis pillars, each 200-300 words long. Every pillar does three things: it leads with a key statistic, quantifies the financial impact and includes a timeline. In the report, this section sits on pages 2-5 together with the Risk Assessment. Following that pattern, she merges her nine reasons into four pillars, opens each with its strongest number, and states how much it matters financially and by when.